`user.message` and `document.url` are the two attributes on the Claude for M365 `agent.query` span (the root span of a user turn, sent to a custom OpenTelemetry collector) that carry user-generated content. `user.message` holds the user's prompt, truncated to the attribute size cap, which defaults to 4,000 characters. `document.url` holds the URL of the open Office document. A related attribute, `user.message_chars`, gives the prompt's length before truncation. When an administrator-managed settings document delivers the collector, the add-in includes only the content categories the administrator selected.